**I've had Claude summarize journal AI policies before, but the summaries are hard to check against a long document. How do I get answers I can verify?**

Specify the answer format. After listing your questions about the policy, add the instruction used in Claude Academy's AI Fluency for Scientists course (beta):

```
For each question, give me a one-sentence answer, the exact quote it rests on, and the heading of the section the quote is in. If the document doesn't answer a question, say so, and tell me which other document might.
```

Each answer then comes with a quote and a heading that you can look up in the policy. Where the policy is silent, Claude has been asked to say so and to name another document that might cover the point.